**Which beta header applies when attaching a memory store to a session?**

*I know Memory Stores in Claude Managed Agents use `agent-memory-2026-07-22`. So when I hook a store up to a session over raw HTTP, I switch to that header, right?*

Stay with `managed-agents-2026-04-01` for that request. Attaching a memory store to a session counts as a session call, and session calls in the Managed Agents beta use the main header even when a memory store is involved:

```
anthropic-beta: managed-agents-2026-04-01
```

The endpoint being called decides the header. `agent-memory-2026-07-22` takes over only on memory store endpoints. The Anthropic SDK follows the same split, setting `managed-agents-2026-04-01` on `client.beta.sessions.*` calls and `agent-memory-2026-07-22` on `client.beta.memory_stores.*` calls.